The CTO of a startup making a crossword-clue generator on the Claude API has one request: the key that encrypts the app's Claude data should be one the company creates in its own AWS account. The developer asked to plan the work wants to know how big the job is.

The feature is customer-managed encryption keys (CMEK) with AWS KMS, and the setup breaks into three parts. First, create a key in AWS KMS. Second, write a key policy that grants Anthropic access to that key. Third, put the key to use in Claude Platform or Claude Enterprise, whichever the company runs.

One check comes before all of this. If the Claude Console sidebar reads **Account managed by AWS**, these steps don't apply, and the organization follows the separate setup for CMEK on Claude Platform on AWS.